**Code review: moving a memory store lookup to Claude Platform on AWS**

A teammate ported a script that retrieves a Claude Managed Agents memory store through the beta Retrieve a Memory Store endpoint. The draft changed the host and kept the rest:

```bash
curl https://aws-external-anthropic.$AWS_REGION.api.aws/v1/memory_stores/$MEMORY_STORE_ID \
    -H 'anthropic-version: 2026-10-21' \
    -H 'anthropic-beta: agent-memory-2026-07-22' \
    -H "Authorization: Bearer $ANTHROPIC_API_KEY"
```

**Comment 1: authentication.** The regional host is right, but the bearer API key belongs to the direct `api.anthropic.com` call. Anthropic's AWS sample signs the request with AWS SigV4, using `--aws-sigv4` and `--user`, and sends the session token in `x-amz-security-token`.

**Comment 2: workspace.** A memory store is a named container for agent memories, and it is scoped to a workspace. The endpoint lists `anthropic-workspace-id` as an optional string header, next to the optional `anthropic-version` (string) and `anthropic-beta` (array of AnthropicBeta). The AWS sample does send it, so add it here.

The revised request:

```bash
curl https://aws-external-anthropic.$AWS_REGION.api.aws/v1/memory_stores/$MEMORY_STORE_ID \
    -H 'anthropic-version: 2026-10-21' \
    -H 'anthropic-beta: agent-memory-2026-07-22' \
    --aws-sigv4 "aws:amz:$AWS_REGION:aws-external-anthropic" \
    --user "$AWS_ACCESS_KEY_ID:$AWS_SECRET_ACCESS_KEY" \
    -H "x-amz-security-token: $AWS_SESSION_TOKEN" \
    -H "anthropic-workspace-id: $ANTHROPIC_AWS_WORKSPACE_ID"
```

**Comment 3: the result.** Code that consumes the response should expect a `BetaManagedAgentsMemoryStore` object, which is what `GET /v1/memory_stores/{memory_store_id}` returns. Its `type` is `"memory_store"`. Note that `$AWS_REGION` appears twice, once in the hostname and once in the signing string.